Dariela runs platform engineering at a logistics company with AWS accounts in several places, including one in AWS China. She wants Claude to check shipment data from Slack, and she has three candidate roles.

The feature for this is federated agent access in Claude Tag, which lets Claude use an AWS role in Slack channels under the organization's agent identity. The connection's **Role ARN** field takes only a commercial-partition IAM role in this form:

```
arn:aws:iam::<account>:role/<name>
```

AWS GovCloud and AWS China roles aren't supported, so the role in her China account is out and she picks one from a commercial account. When a colleague in another department asks to add that same role a second time, she explains that a role can be connected only once in the organization.